**Q: I'm building an MCP server with events. Can one event type return a real cursor sometimes and `null` other times, depending on what's handy?**

Avoid mixing them. SEP-3415 (the MCP Events extension, created 2026-10-05) says servers SHOULD be consistent for each event type. A type that ever returns a non-null cursor, the opaque string marking a position in the event stream, SHOULD always return one. A type that returns `null`, meaning it does not support replay, SHOULD always return `null`.

The reason is client logic. With consistent behavior, a client can branch once at subscribe time instead of on every delivery. Replay is optional per event type, so two types on the same server can still differ from each other.